Three steps bring computer use from Claude Haiku 4.5 over to Claude Haiku 5.5 in Messages API code. First, stop sending the `computer-use-2025-01-24` beta header. Second, take `computer_20250124` out of `tools`, since a Claude Haiku 5.5 request that still declares it fails with a 400 error, and put the new toolset entry there. Third, apply the other request and agent-loop changes described for migrating from `computer_20251124`. The entry added in step two declares the computer use toolset, `computer_toolset_20260801`:

```json
{"type": "computer_toolset_20260801"}
```